**Can a developer in Claude Code pick up a custom Skill that our admin just pushed through the Skills API?**

No. A custom Agent Skill (a directory holding `SKILL.md` and any bundled files) exists only on the surface where someone uploaded it. The copy your admin sent to the Claude API is invisible to Claude Code and to claude.ai. The same holds in the other direction: a custom Skill added on claude.ai or in Claude Code does not appear on the API.

Each surface needs a separate upload and separate management. Custom Skills do not sync between surfaces, so an organization that deploys to more than one has to build its own synchronization process. Keep the Skill source files in Git and have that process work from the repository.